You sent a few Messages API requests right after pointing OpenTelemetry export at a new workspace, and your tracing backend is still empty. Give it up to one minute, the time the Claude API can take to start delivering spans from a newly covered workspace. If nothing appears after that, confirm two things about the telemetry destination, the saved OTLP endpoint that receives spans: it must be enabled, and it must include the workspace that made the requests.